`incident-investigate` in the claude-tag-oncall plugin for @Claude in Slack covers more than single incidents. It also handles the alert feed itself, with prompts such as "@Claude which of these alerts matter?", "@Claude did we miss anything overnight?" and "@Claude is this channel too noisy?". Customer-problem reports go to the same skill, for example "@Claude support escalated this ticket <link> — what went wrong?".